**How do I disconnect a GitHub organization from our Claude Team workspace so that it stays disconnected?**

That takes two steps and an Owner role, on Team or Enterprise plans alike. First, go to the Git providers page at claude.ai/admin-settings/source-control, open the row menu for that GitHub organization, and select **Unlink from this workspace**.

Unlinking leaves the Claude GitHub App installed on the organization, so it could be linked again later. To prevent that, do one of two things: limit which accounts can be linked, using the **Only allowed accounts can be linked** setting on the same page, or uninstall the app from the organization on GitHub.